# Decision guide: handling a `Read` result in the TypeScript Agent SDK

The built-in `Read` tool returns file contents in a format suited to the file type. In the TypeScript Agent SDK the result is `FileReadOutput`, a discriminated union, meaning the `type` field tells you which shape you have. Check `type` first, then follow the matching branch.

**`"text"`.** Use `file.content`, along with `numLines`, `startLine` and `totalLines`. Two optional fields affect what you do next. When `truncatedByTokenCap` is true, a whole-file read exceeded the token cap and was auto-paginated, so the content is only a partial first page. When `notText` is set, it gives the reason the `Edit` tool would refuse the file: `utf16be`, `utf32le`, `not_utf8`, `nul` or `utf16le_odd_length`.

**`"image"`.** Decode `file.base64`. The nested `file.type` is `image/jpeg`, `image/png`, `image/gif` or `image/webp`.

**`"notebook"`.** Work from `file.cells`. If `file.part` exists, the notebook was too large to read whole and `cells` holds only some of it. The `part` object reports `firstCell` and `totalCells`.

**`"pdf"`.** The document arrives as `file.base64`, with `filePath` and `originalSize` beside it.

**`"parts"`.** The `file` object supplies a `count` and an `outputDir`. The optional `firstPage` is the document page number of the first extracted page, and it labels the page images in the `tool_result` content. Don't look for image data in `pages` on the emitted `tool_use_result`. That key is in-process only. The page-image bytes are delivered as image blocks in the `tool_result` content and aren't retained on the emitted result, so `pages` is absent there.

If your question is whether the result covers the entire file, check `truncatedByTokenCap` on text results and `part` on notebook results.